**Q: If I remove a project document through the Compliance API, can I get it back later? I assumed it went into some kind of trash folder first.**

No, that assumption is wrong. The Claude API's Compliance API has an endpoint named "Delete project document", and what it performs is a hard delete: the project document is removed permanently. The endpoint exists so that a project document can be deleted for compliance purposes, and it is described as a permanent removal rather than a move to a holding area. Treat each call to `DELETE /v1/compliance/apps/projects/documents/{document_id}` as final, and confirm that you have the right document ID before you send the request.